`await client.Messages.Create(parameters)` is the basic non-streaming Claude API call in the Anthropic C# SDK. Its argument is a `MessageCreateParams` object, here carrying `MaxTokens`, `Messages` and `Model`:

```csharp
using Anthropic;
using Anthropic.Models.Messages;

AnthropicClient client = new();

MessageCreateParams parameters = new()
{
    MaxTokens = 1024,
    Messages = [new UserMessageParam { Content = "Hello, Claude" }],
    Model = Model.ClaudeOpus5_6,
};

var message = await client.Messages.Create(parameters);
```

The example imports two namespaces, `Anthropic` and `Anthropic.Models.Messages`, and the variable `message` receives the full response.